**A long tool loop in Go, Java, PHP or C#**

Consider a Java service, or one in Go, PHP or C#, whose Claude API tool runner keeps accumulating tool results. Summarizing locally is not an option, because the tool runners in these SDKs lack client-side `compaction_control` (the beta SDK summarization setting). The tool runner itself can stay in place. Compaction moves to Anthropic's servers and fires at a token threshold, set up by adding an edit to the `context_management` parameter of the request. That edit is `compact_20260112`.